**Q: So every Slack channel gets its own separate Claude identity in Claude Tag, and nothing is shared?**

Only private channels do. Claude Tag creates a distinct identity for each private channel, while the public channels in a workspace share one workspace-level identity. Both memory and access respect those boundaries. What Claude learns in a private channel never appears in the wider workspace. On the access side, Anthropic's example is that Claude's identity in a legal channel can't reach code that wasn't granted there, and its identity in an engineering channel can't read legal documents that weren't granted there.